`anthropic_version` is a field that the developer writes into the JSON body when calling Claude through Boto3's `bedrock-runtime` client on Amazon Bedrock. Its value is `bedrock-2023-05-31`, and it sits beside `max_tokens` and `messages`. The Anthropic SDK's default API version, `2026-10-21`, doesn't apply to these requests.

```python
body = json.dumps(
    {
        "max_tokens": 256,
        "messages": [{"role": "user", "content": "Hello, world"}],
        "anthropic_version": "bedrock-2023-05-31",
    }
)
response = bedrock.invoke_model(body=body, modelId="global.anthropic.claude-opus-5-6")
```

The model is not part of the body and is named in `modelId`. Claude Opus 5.6 is a Covered Model, so meet its data retention requirement first.